**Building a voice assistant on the Claude API. Callers hear dead air after asking something. Will streaming make responses finish sooner?**

Mostly it won't shorten the total. Silence before the first output has its own levers: streaming, the thinking display, a status line, a spoken holding phrase, and no thinking up front. For voice, a holding phrase such as "let me check that" fills the gap the way a status line does on screen. These levers change how long the wait feels more than how long it is. Watch the thinking display in particular, because a display setting can delay the first text. Removing thinking up front trades away capability, so run it past your eval.